**Three tools, three credentials?**

Q: Our team is split: one person prototypes in cURL, I like the `ant` CLI, and the final job will be C#. For connecting our own bucket to Claude Platform, does each tool authenticate differently?

A: All three use the same kind of credential. Setting up customer-owned storage for Enterprise Frontier Safeguards (EFS, in beta) through the Admin API takes an access token with the `org:admin` scope on every request, and that token must belong to an account with the admin role. Both conditions apply to cURL, `ant`, and the Anthropic SDKs, including C#.

Delivery is what changes. In cURL, you put the token in the `authorization: Bearer` header. For `ant` and the C# SDK, set `ANTHROPIC_AUTH_TOKEN` and unset `ANTHROPIC_API_KEY`, since they send the API key when both are set.